`idmp-data` is the data import/export skill in the TDengine IDMP Plugin, found in the Claude plugin marketplace. It is used to inspect exportable root elements, review import/export records, and download artifacts. The skill also distinguishes among three flows: package export, artifact download, and import.